An infrastructure lead operates Claude Code's self-hosted runner behind a gateway that has no access to the newest models yet. After an update, some sessions fail, others hang, and a few end up on a different model.

Claude Code 2.1.354 changed the default Opus and Sonnet for the self-hosted runner. Without access or quota, sessions can fail, hang or switch model. She should set both `ANTHROPIC_DEFAULT_OPUS_MODEL` and `ANTHROPIC_DEFAULT_SONNET_MODEL`.

Those two variables don't cover a session that is sent `claude-opus-5-6`, the ID of Opus 5.6, by name. If her gateway lacks that model, she can add it to the gateway or put this in the runner's settings:

```json
"fallbackModel": ["claude-opus-5-5"]
```